# How to archive a vault credential with curl on api.anthropic.com

These steps archive a credential stored in a vault by calling the Claude API's beta Archive a Credential endpoint at `api.anthropic.com`.

**1. Collect the two identifiers.** Put the identifier of the vault that contains the credential in `VAULT_ID`, and the unique identifier of the credential in `CREDENTIAL_ID`. They fill the string path parameters `vault_id` and `credential_id`.

**2. Set the API key.** The command reads it from `ANTHROPIC_API_KEY` and sends it as a bearer token in the `Authorization` header.

**3. Send the request.**

```bash
curl https://api.anthropic.com/v1/vaults/$VAULT_ID/credentials/$CREDENTIAL_ID/archive \
    -X POST \
    -H 'Content-Length: 0' \
    -H 'anthropic-version: 2026-10-21' \
    -H 'anthropic-beta: managed-agents-2026-04-01' \
    -H "Authorization: Bearer $ANTHROPIC_API_KEY"
```

The command carries no request body, because the URL already names the credential. `-X POST` sets the method, and the header `Content-Length: 0` declares the empty body. Anthropic's example for Google Cloud includes the same `Content-Length: 0` header, while its example for Claude Platform on AWS also sends no body but omits that header.

**4. Read the response.** A 200 response is a JSON object that describes the credential. In Anthropic's example response it has nine fields: `id`, `archived_at`, `auth`, `created_at`, `metadata`, `type`, `updated_at`, `vault_id` and `display_name`. Comparing `id` and `vault_id` with the values from step 1 shows which credential the response describes.